Amazon Bedrock has OpenTelemetry tracing for one Claude API surface, the Messages API, and Amazon Bedrock (bedrock-runtime) has the same. On each of the two platforms, this tracing is available on all models. No other API is listed with OpenTelemetry support on them, so Managed Agents tracing is not part of their listed coverage. OpenTelemetry is the vendor-neutral standard that records a request as a trace made of spans, where each span is one step.